**Telling the artifact from its version in a metadata response**

When a program reads artifact metadata from the Claude API, it gets one identifier for the artifact and another for the particular version. A value shaped like `claude_artifact_version_abc123` identifies the version and is found in `version_id`. A value shaped like `claude_artifact_abc123` identifies the artifact itself and is found in `id`. Both come back from the compliance endpoint `GET /v1/compliance/apps/artifacts/{artifact_version_id}`.